`safeguards-data/` repeats the prefix permissions of five IAM roles in an Amazon S3 bucket used for Enterprise Frontier Safeguards (EFS, in beta) customer-owned storage. For `ingest`, `read`, `maintenance`, `media-erasure` and `verify`, which Anthropic uses to access the bucket, a permission on a prefix applies to the same prefix nested under `safeguards-data/`, as in `safeguards-data/slab/`. The bucket policy and the lifecycle rules cover those nested prefixes as well.